**Q: Any copy-paste commands for verifying that a Zoom Cobrowse deployment is responding?**

Yes. The Cobrowse preflight runbook in the partner-built Zoom plugin (anthropics/knowledge-work-plugins on GitHub) gives three `curl` calls against the base URL held in `COBROWSE_BASE_URL`:

```bash
curl -sS -i "$COBROWSE_BASE_URL/customer"
curl -sS -i "$COBROWSE_BASE_URL/agent"
curl -sS -i "$COBROWSE_BASE_URL/api/config"
```

The first two request the page for the customer, who starts the session, and the page for the agent, who joins it. The third requests the backend config endpoint. The expected result is that the customer and agent pages load and that `/api/config` returns valid JSON flags.